Every morning Olu edits his team's committed Claude Code settings to silence the tips under the spinner, and every evening he reverts the edit so that it doesn't land in a pull request.

Project local settings replace this routine. The file `.claude/settings.local.json` applies to one person in one project, and it sits above the shared `.claude/settings.json` in precedence. Olu puts his value there:

```json
{
  "spinnerTipsEnabled": false
}
```

His sessions in that project stop showing tips, and his teammates' sessions don't change. Claude Code keeps the file out of git when it creates the file itself; if Olu creates it by hand, he must add it to `.gitignore`. Managed settings and the `--settings` flag still rank above the local file.